Structured outputs are the replacement for a prefill that enforced an output format, once code moves to Claude Haiku 5.5. A prefill is an assistant turn placed last in the Messages API `messages` list for the model to continue. Claude Haiku 4.5 accepts one when thinking is off. Claude Haiku 5.5 returns a 400 error for it with thinking on or off, so `messages` has to end with a user turn. For classification, tools with enum fields are the other way to control the format.